An audiovisual technician at an engineering firm is scripting a call that retrieves the dialing address and passcode for a Zoom webinar. Because the call fetches something, he searches the permissions that start with `webinar:read` and finds nothing that fits.

The endpoint is "Get a webinar SIP URI with passcode", and its permission uses a different action than the name suggests. The Zoom plugin in Anthropic's knowledge-work-plugins repository includes a reference to granular scopes, the OAuth permission strings listed for each Zoom API endpoint. According to that reference, this endpoint takes a write scope despite the word "Get":

```
webinar:write:sip_dialing
webinar:write:sip_dialing:admin
```

Those are the only two forms given. Most webinar endpoints also list a `:master` variant, but the reference has none for this one. The technician picks from the two `write` strings.